Claude Code's diff panel, which `/diff` opens beside the conversation in fullscreen rendering, lists the changed files with their added and removed line counts. Each file's diff is shown under that list. Claude Code refreshes the panel every time Claude edits a file or runs a shell command. To close it, run `/diff` again or click the `✕` in its header. The panel needs Claude Code v2.1.287 or later.